A car repair shop's diagnostic helper reads one fault code, weighs what it means, asks the mechanic to check a part, and only then chooses the next reading. The developer wonders whether scripting these calls would speed things up.

Programmatic tool calling on the Claude API runs tool calls from Claude's code in a code execution container (`code_execution_20260120` or later), and this helper is a weak fit on three counts. The flow is strictly sequential, with each call depending on Claude reasoning over the last result, so a script cannot skip the model round trip. The tools need immediate feedback from the mechanic between calls. The calls are also few and their responses small, so container and script overhead can exceed the savings, especially on a conversation's first turn.

The developer keeps these tools direct by omitting `allowed_callers` or setting it to `["direct"]`.